Owen, a DevOps engineer, wants a record every time a Claude Code settings file changes on a build server. His current workaround is a scheduled script that compares file copies. He also hopes a better mechanism could veto policy changes he didn't expect.

Claude Code's `ConfigChange` hooks cover the first wish: they can log edits to local settings files, and `managed-settings.json` is among those files. Their reach has limits. Claude Code doesn't run these hooks when server-managed settings (the policy that Claude for Teams and Claude for Enterprise organizations deliver from Anthropic's servers) arrive or refresh. It also doesn't run them when an MDM profile or a registry policy changes.

The second wish is not possible, since a hook cannot block a `policy_settings` change. For changes to server-managed settings, Owen needs the audit log events from the compliance API or audit log export, with access arranged through the Anthropic account team.